**Which services do I provision for EFS on Google Cloud?**

*Using Claude Models on Google Cloud (Anthropic managed). Where does the bucket go, and where do the keys go?*

Both stay in Google Cloud. For Enterprise Frontier Safeguards (EFS, in beta) on Claude Models on Google Cloud (Anthropic managed):

- **Bucket:** your customer-owned storage, which receives Sealed Safety Data (encrypted prompts, responses and model reasoning), is in Google Cloud Storage.
- **Keys:** your customer-managed encryption keys (CMEK) are in Google Cloud KMS.

Amazon S3 isn't a supported bucket provider on this platform. Check what a key turns off before attaching one, since attaching it is permanent and disables some features.